A game studio on Amazon Bedrock has two workloads: a Managed Agents job that drafts quest lines, and direct Messages API calls that write short item descriptions. The lead wants one model for both, with thoroughness dialed up or down per job.

That dial is effort, the parameter that trades response thoroughness against token use. It is set as `output_config.effort` on a Messages API request, and as `effort` on the agent's model object or in a session's model override in Managed Agents.

On Amazon Bedrock the two APIs have different model lists for effort. Claude Fable 5.2, Claude Mythos 5.2, Claude Opus 5.6, Claude Opus 4.6, Claude Opus 4.5, Claude Sonnet 5.6 and Claude Sonnet 4.6 appear only for Managed Agents. Claude Mythos 5 appears only for the Messages API. The studio needs a model on both lists, such as Claude Opus 5.5 or Claude Sonnet 5.5.